Omar builds test fixtures for a Model Context Protocol (MCP) client. He needs a realistic reply for the case where the tool name in a request header differs from the tool name in the body, and so far his mock returns plain text.

SEP-2243, the MCP header standardization proposal for the Streamable HTTP transport (created 2026-02-04), gives the shape. The reply is a JSON-RPC error response carrying code `-32001` (`HeaderMismatch`) and a message that describes the disagreement:

```json
{
  "jsonrpc": "2.0",
  "id": 1,
  "error": {
    "code": -32001,
    "message": "Header mismatch: Mcp-Name header value 'foo' does not match body value 'bar'"
  }
}
```

Here `Mcp-Name` is the header that mirrors `params.name` or `params.uri`. Omar's mock server sends this body with HTTP status `400 Bad Request`. The SEP has Final status and is preserved as history, so the current MCP specification decides if the two ever differ.